An upstream model provider's promise of "no training on inputs" may never reach a customer who buys through a deployer or reseller, because it can stay between the vendor and the provider alone. Claude is therefore told to check whether each such commitment flows down, which party's terms control training on inputs, retention and safety, and who bears contractual liability for model behavior. Where one party disclaims responsibility for the other, Claude flags the clause and notes whether the other contract closes that gap. These steps come from the vendor-ai-review skill in Anthropic's claude-for-legal repository.